A market-research tool answers each question by having a lead agent on the Claude API dispatch several helper agents. The developer allowed one retry per user question. When two helpers were declined on the same question, the first used up the retry and the second failed outright.

The allowance was attached to the wrong unit. One user turn can produce several refusals, meaning responses with `stop_reason: "refusal"`, for example one from the agent and more from its subagents. Retries after refusals should be budgeted for each request, so every call has its own count.

In this tool, the retry counter moves from the user's question to the individual API call. Each retry also has to change something, such as rephrasing the declined turn or using a fallback model where the refusal's category allows it, because the same request to the same model usually gets refused again.